To confirm that Excel, PowerPoint, Word, or Outlook really crashed while Claude for M365 was working in it on Windows, check the Application log in Event Viewer, the Windows tool that separates a crash from a hang. The record of the crash itself has the Error level and identifies which module faulted. Its number is 1000, and Microsoft Learn describes event 1000 at that level as the actual crashing event.